**Never restart an on-demand runner to upgrade it**

Because an on-demand Claude Code self-hosted runner has a single-use work order, restarting it is not a way to deliver a new version. A running one, even a standby launched through `--min-idle`, stays on its old version until it exits. New versions arrive with newly booted runners instead. Review the changelog between the two versions, then swap the image started by your `spawn-runner` hook. This applies to self-hosted environments, offered in public beta on Team and Enterprise plans.